Daniel works in marketing at a company on a Claude Team plan. He made a campaign calculator and wants to send it to an outside agency as a plain link, but that choice is grayed out.

On Claude Team and Enterprise plans, the "Who has access" setting of an artifact offers "Only people invited," "Anyone at [your organization's name]," or "Anyone with the link." While nobody has been added, it shows "Only you."

"Anyone with the link" has a condition. It is available only when the organization's External sharing setting is on, or when an Owner has allowed that specific artifact individually. Daniel should ask an Owner or Primary Owner. If the calculator were meant only for coworkers, "Anyone at [your organization's name]" would be the fitting choice.